A community theater's ticketing tool sent 400 show-blurb requests to Claude in bulk, and its waiting loop never exits. The developer guessed that the finished state would read "complete" and keeps rechecking the object returned at submission.

Both guesses need correcting for the Message Batches API. The `processing_status` value that marks a finished batch is `"ended"`. Fresh status comes from calling `client.messages.batches.retrieve` again with the batch ID on every pass. With the Anthropic Python SDK, a pause of 60 seconds between calls looks like this:

```python
import time

while True:
    batch = client.messages.batches.retrieve(message_batch.id)
    if batch.processing_status == "ended":
        break
    time.sleep(60)
```

Most batches end within 1 hour, with a 24-hour maximum. An ended batch can still contain errored requests, so the tool should check each result's type before publishing blurbs.